**Q: Exact IAM policy for AWS sign-in, Claude Desktop on 3P to Claude Platform on AWS?**

Attach this inline policy to a permission set in IAM Identity Center, swapping in your own workspace ARN:

```json
{
  "Version": "2012-10-17",
  "Statement": [
    {
      "Effect": "Allow",
      "Action": [
        "aws-external-anthropic:CreateInference",
        "aws-external-anthropic:CountTokens"
      ],
      "Resource": "arn:aws:aws-external-anthropic:us-west-2:123456789012:workspace/wrkspc_01AbCdEf23GhIj"
    },
    {
      "Effect": "Allow",
      "Action": "sts:TagGetWebIdentityToken",
      "Resource": "*"
    },
    {
      "Effect": "Allow",
      "Action": "sts:GetWebIdentityToken",
      "Resource": "*",
      "Condition": {
        "ForAnyValue:StringEquals": {
          "sts:IdentityTokenAudience": [
            "https://api.anthropic.com",
            "https://platform.claude.com"
          ]
        },
        "StringEquals": {
          "aws:CalledViaLast": "aws-external-anthropic.amazonaws.com"
        }
      }
    }
  ]
}
```

The first statement scopes `CreateInference` and `CountTokens` to one workspace. The second allows `sts:TagGetWebIdentityToken` on any resource. The third allows `sts:GetWebIdentityToken` under two conditions, one on the token audience and one on `aws:CalledViaLast`. Assign the permission set and your users to the AWS account that has the workspace.